**Tool names for building Softr automations**

Building a multi-step automation in Softr, called a workflow, draws on a set of named tools. A workflow is created with `create_workflow`, nodes are added with `add_node` and removed with `delete_node`, and branching is covered by `add_branch_node` and `create_branch`. Claude gets these five tools, among others, from the Softr connector in the Claude marketplace.